An agent built on `claude-sonnet-4-6`, `claude-opus-4-8` or `claude-opus-4-5-20251101` runs on a model that is supported for reaching an MCP server with its own agent identity. The same is true of `claude-haiku-4-5-20251001`, `claude-haiku-5-5`, `claude-sonnet-5-6`, `claude-opus-5-6`, `claude-mythos-preview`, `claude-mythos-5-2` and `claude-fable-5-2`, among others. The mechanism is the workload authorization grant, a short-lived JWT in Claude Managed Agents that is in beta on the Claude API and available by request.